Some commands probe certain paths as part of their expected behavior, and inside Claude Code's Bash sandbox those probes can show up as violation reports. To silence the reports for such paths, configure `sandbox.ignoreViolations`. All four kinds of settings file accept this key, so it can be placed in user settings, project settings, local settings, or the managed settings deployed by an organization.